**The second look in the pull request review crew**

The pull request review crew is a quickstart in Anthropic's GitHub repository anthropics/claude-quickstarts, kept in the `pr-review-crew` folder. It has a group of Claude agents review each pull request that is ready for review, and it leaves one comment with a risk rating and a fix for each proven bug. A person decides what merges.

One of its prompt files, `prompts/again.md`, asks for a second pass. It opens with the line "Go back over your review once more before you finish." The agent that receives it has already reviewed the pull request, and the prompt directs that agent back into each changed function or branch with specific work to do.

The first piece of work concerns places already known to be faulty. Where the agent found one fault in a changed function or branch, it is told to look in that same place for a second fault, and the second must be a different one.

The next concerns what the change took away. The agent is to read the removed material, which the prompt lists as "comments, checks, clean-up or restore steps." Each of these is treated as a promise that the old code made. The agent must test whether the new code still keeps each promise, and the prompt says that this covers every except branch and every fallback branch. An except branch is the code that handles an exception, and a fallback branch is the alternative path taken when the main one is not used.